"Which of these sessions did what?" asks a cloud analyst at a shipping insurer. His team's claims-drafting tool runs on Claude with data in the company's own Amazon S3 bucket, and he has been guessing the purpose of Anthropic's activity from timestamps alone.

A field in AWS CloudTrail answers the question. Under customer-owned storage for Enterprise Frontier Safeguards, a beta feature of Claude Platform, CloudTrail logs each occasion on which Anthropic assumes one of the customer's IAM roles. Every such record includes a source identity, a value that names the kind of work being done. That value also travels with the session: all later calls made in it carry the same source identity. He can read the source identity on the role-assumption record in **Event history** (region `us-east-2`) and recognize it on the session's subsequent calls.